**What stays constant when Claude requests a file operation**

Reading, replacing, creating and inserting all reach the application in the same wrapper. The block has a `type` of `tool_use`, an `id` of the form `toolu_...`, the tool's `name`, and an `input` carrying `command` and `path`. Only the values and the extra fields vary, as `file_text` shows here:

```json
{
  "type": "tool_use",
  "id": "toolu_01A09q90qw90lq917835lq9",
  "name": "str_replace_based_edit_tool",
  "input": {"command": "create", "path": "notes.txt", "file_text": "First line\n"}
}
```

Four exact spellings are valid for `command`: `view`, `str_replace`, `create`, `insert`. This is the call format of the text editor tool in the Claude Messages API.